So that an always-on agent doesn't tell its user the same thing twice across its many separate runs, it should track what it has already said. A developer can either have the worker (the service that picks up events and starts each run) load the agent's most recent few messages with the user, or keep a dedicated file that is read in whenever a run begins. In Anthropic's "Building always-on agents," this category of memory is named past messages.